A legacy-code migration assistant keeps a large repository overview in its cached prompt and adds freshly pasted files on each turn. After one refusal, the retry on a fallback model shows `usage.fallback_credit.status` as `redeemed`, yet a cache write is still billed. The developer starts drafting a bug report.

Nothing is broken. Fallback credit, a beta on the Claude API enabled with the `fallback-credit-2026-07-01` header, has a defined scope: it credits only the part that the first model read from its cache. If the refused request read the repository overview from the cache but not the new files, the overview is what the credit covers, and a cache write on the rest can still be billed. A status of `not_applied` would be a different matter, with `reason` naming the check that failed.